`wait_20261101` is the tool type that a Messages API request lists in `tools` to use async tools, the feature in which an application answers a slow custom tool call immediately and delivers the outcome later. The entry needs only a type and the name `wait`, and it sits next to the application's custom tools:

```json
"tools": [
  {
    "name": "run_tests",
    "description": "Run the test suite of one package. A run takes minutes.",
    "input_schema": { "type": "object", "properties": { "package": { "type": "string" } }, "required": ["package"] }
  },
  { "type": "wait_20261101", "name": "wait" }
]
```

Claude Opus 4.8 and newer models accept it, and async tools need no beta header of their own. An older model returns a 400 error for a request that contains the wait tool.